# Code review: a Ruby service moving to Claude API version 2026-10-21

The pull request upgrades the Claude API's Ruby SDK to v2 for API version `2026-10-21` and leaves these calls unchanged:

```ruby
runner = client.beta.messages.tool_runner(
  # ...
  compaction_control: {enabled: true, context_token_threshold: 100_000}
)

page = client.models.list(betas: [beta])
```

**On the tool runner.** `compaction_control:` no longer exists. It configured client-side compaction (summarizing the conversation with an extra request), and it had already been raising an `ArgumentError` since v1.74.0. Please switch to the server-side version, which is a beta:

```ruby
runner = client.beta.messages.tool_runner(
  # ...
  betas: ["compact-2026-01-12"],
  context_management: {
    edits: [{type: :compact_20260112, trigger: {type: :input_tokens, value: 100_000}}]
  }
)
```

If we would rather pick the moment ourselves than rely on a token count, the runner has `#compact_before_next_turn` for that.

**On the model listing.** This line is easy to miss because nothing raises. In this release, `client.models.list` and `client.models.retrieve` let `betas:` through without an error, but the `anthropic-beta` header is no longer set. The call belongs on the beta namespace:

```ruby
page = client.beta.models.list(betas: [beta])
```

That change also alters the result class. The methods on `client.beta.models` return `Anthropic::Beta::BetaModelInfo`, while the non-beta methods return `Anthropic::ModelInfo`, so check any code that refers to the class by name.

**One more search before merging.** The Ruby SDK drops the legacy Text Completions API in this upgrade. Any remaining use of it has to move to the Messages API, since newer models and features don't support Text Completions.